A Claude or Console user should not expect an instant human answer after sending a support message, since response times depend on the plan and on the severity of the problem. The reply comes later, in the conversation where the request began. For accounts with human support access, the handoff happens when Fin, Anthropic's AI support bot, finds that further investigation is required and forwards the inquiry to a specialist on the Product Support team.